"Same ticket, more tokens, so it's pricier," concludes a developer at a parking-app company after running one bug report through an older Claude model and a newer one.

That comparison is tilted by construction. The same text costs about 30% more tokens on Claude 4.7 and later models, so judging per token makes them look more expensive. The fair measure is cost per solved task, which also counts what failed attempts cost.

On Anthropic's coding benchmarks, no upgrade within a model family solved fewer tasks, and most cost less per solved task. There were exceptions: on SWE-bench Pro problems, Claude Opus 5 cost more per solved task than Claude Opus 4.8 and solved more, as did Claude Fable 5.2 at `high` effort against Claude Fable 5.1. She should run a batch of tickets on both models and price the fixes that pass.